The same finished test run gets reported to Claude twice by a car-rental firm's Python agent, and runs that crashed are never described properly. The collector reads completed jobs without removing them and assumes that each one succeeded.

In Anthropic's Python example for async tools on the Claude Messages API, the `take_finished` helper cleans up before it builds a result. `running` maps a `tool_use_id` to its future, and `packages` maps it to the package name. For each done future:

```python
del running[tool_use_id]
package = packages.pop(tool_use_id)
error = future.exception()
if error is None:
    results.append(
        {
            "type": "tool_result",
            "tool_use_id": tool_use_id,
            "content": future.result(),
        }
    )
else:
    results.append(
        {
            "type": "tool_result",
            "tool_use_id": tool_use_id,
            "content": f"{package}: {type(error).__name__}: {error}",
            "status": "failed",
        }
    )
```

Deleting the entry keeps the call from being collected again. If `future.exception()` is `None`, the result is a normal final one. Otherwise it is marked `"failed"`, and its content gives the package, the exception's class name and its message.